"Do we need special logic so it knows when to call the outside tools?" a reviewer wrote on Joaquín's pull request. His ski-resort concierge app, built on the Claude API, already had tools he defined himself, and he had just added tools hosted by a lift-ticket company.

The new tools come from a remote MCP server, a server that offers remote access to services and tools through the MCP protocol. Joaquín connected it with the Anthropic MCP connector API after reviewing its documentation, security practices and terms and obtaining credentials.

He can answer the reviewer briefly. Once connected, remote MCP tools follow the same triggering behavior as any other tool. Triggering refers to when Claude uses a tool, and being hosted by another company does not give a tool different rules. What the team knows about triggering for its own tools also covers the lift-ticket tools.